Existing monitoring, such as a SIEM that already ingests a Claude Enterprise organization's Activity Feed, can catch the moment Inference hooks stop enforcing because the AI security server kept failing. One prerequisite applies: the Compliance API must be enabled for the organization, or the event is not recorded. Administrators hear about the trip separately through the notification center in claude.ai. For the feed-based alert, match on the activity named `inference_hooks_circuit_breaker_tripped`.